**Q: While cleaning up our self-hosted Managed Agents config I deleted `mail.username` but left the environment alone. Now there's an error about a password variable. Isn't a leftover variable harmless?**

Not this one. A self-hosted Claude Managed Agents server treats `mail.username` and the `CMA_MAIL__PASSWORD` environment variable as a pair, so set both or neither. Your cleanup produces this message:

```text
the CMA_MAIL__PASSWORD environment variable is set and mail.username is not
```

Put `mail.username` back, or remove the variable.

The reverse mistake has its own message, `mail.username is set and the mail password is not`. For that one, set `CMA_MAIL__PASSWORD` or remove `mail.username`. Both messages show in the server log and in `check-mail` output. Restart the server once the pair matches.